Braven called Claude "a key lever" in its effort to use AI effectively. In a testimonial on the Claude for Nonprofits page, it said that everyone in the organization has access and that it ran its own training. Braven added that its IT team built Claude skills, which the whole organization now shares.